**Questions and answers: what the vsql-extension-builder workflow keeps and hands over**

*What does this skill build?*
The `vsql-extension-builder` skill belongs to VillageSQL Skills, a plugin in the Claude marketplace. It builds extensions for VillageSQL, which is MySQL with extensions, in the form of custom SQL functions or custom types. Its listing describes the results as production-quality and says they are built end-to-end through a structured, persona-driven workflow with 7 phases.

*How does information survive from one phase to the next?*
Each phase produces tracked artifacts. These are architecture docs, limitation logs, acceptance criteria and test output, and their stated purpose is that nothing gets lost between steps.

*What happens when a session is interrupted partway through?*
The user says `resume`. This works at any point, and it picks the workflow up from the last completed gate, a gate being one of the quality checkpoints attached to the phases.

*Which documents does the workflow generate at the end?*
Final documentation generation covers four items: a README, a TESTING guide, known limitations, and a structured closing summary.

*Does anything accompany the known limitations?*
Yes. The known limitations come with upstream issue drafts. Limitations therefore appear in two places in the workflow's output, as limitation logs among the tracked artifacts and as known limitations in the final documentation.